**Incident Review: A Leftover API Key and the Anthropic Terraform Provider**

**Summary.** An engineer's first plan with the Anthropic Terraform provider (beta) stopped before it changed anything. The cause was an environment variable left over from another project.

**What happened.** The engineer followed the usual terminal sequence for a first run:

```bash
ant auth login
export TF_VAR_organization_id="00000000-0000-0000-0000-000000000000"

terraform init
terraform plan
terraform apply
```

The zeros stand for the team's real organization ID. `ant auth login`, a command of the `ant` CLI, saved the login in a profile, which is a named configuration file that the provider uses. `terraform init` succeeded, and then `terraform plan` refused to go on.

**Cause.** The shell still exported an `ANTHROPIC_API_KEY` that belonged to a different organization. That variable overrides a saved login, and so does `ANTHROPIC_AUTH_TOKEN`, so the provider used the old key instead of the fresh profile.

**What contained it.** The configuration was pinned to one organization:

```hcl
provider "anthropic" {
  organization_id = var.organization_id
}
```

With `organization_id` set, every plan verifies that the credentials belong to that organization and halts when they do not. The mismatch therefore surfaced at plan time, and nothing was applied to the wrong organization.

**Fix.** The engineer ran `unset ANTHROPIC_API_KEY` and repeated the plan, which used the profile and passed the organization check.

**Follow-up actions.**
- Before signing in, remove `ANTHROPIC_API_KEY` and `ANTHROPIC_AUTH_TOKEN` from the shell with `unset` if either is exported.
- Confirm the organization ID in the output of `ant auth status`, or on the Organization settings page in the Claude Console.